**Q: Our team is getting new laptops. Can members on Claude for Government carry their Claude Desktop data over to the new machines?**

Yes, once an administrator turns on the setting for it. Claude for Government release 2026.11.17.1 added **Export and import between computers**, a setting on the Config page. It lets members move their Claude Desktop data to another computer in a zip file. Two conditions apply. The setting is off by default, so it has to be turned on first, and the feature needs Claude Desktop 6.6395.0 or later. Before the laptop swap, turn on the setting and check which Claude Desktop version your members are running.